A colleague emails the results page of a Claude-based parking-appeal letter drafter around as an attachment, because it never appears in anyone else's checkout. Each developer can build it locally instead.

Under the recommended commit from `/claude-api build-eval`, `report.html` is gitignored as derived output. The lite report builder that produces it ships with the claude-api skill and is not in the project's repo. Running any `/claude-api` command extracts it, along with the guides, at `shared/evals/report/build-report-lite.mjs`. After that, run the builder with `node` on the flow directory:

```bash
R="<base directory>/shared/evals/report"
B="$R/build-report.mjs"; [ -f "$B" ] || B="$R/build-report-lite.mjs"
node "$B" .claude/hillclimb/<flow>/
```

`<base directory>` is the "Base directory for this skill" shown when the skill loads. The second line picks the full viewer when it is on disk and otherwise falls back to the lite builder. The result is `.claude/hillclimb/<flow>/report.html`.